A dataset rebuilt on a schedule is a single deliverable that can be checked, and so is a weekly report or a compliance scan's findings file. A conversational run, or one without checkable output, is different and opens with `user.message`. For the deliverable case, a Claude Managed Agents (beta) scheduled deployment uses the same default as sessions do: draft a starter rubric and put a `user.define_outcome` event in `initial_events`.